Moni, the Claude-powered AI assistant at Korean home shopping operator Lotte Homeshopping, produced two headline results in Anthropic's case study of the company. It processed an average of 53 partner questions daily. It also reduced the inquiries that product partners sent to quality assurance (QA) staff by 30-40%. Both figures are as reported in that case study.